# `scroll` and `scroll_to` compared: two ways to move a page in the Claude browser toolset

The beta Messages API of the Claude platform defines a `browser` toolset, a group of actions for operating web pages. Two of those actions move the page, and they are separate tools with different kinds of target.

| | `scroll` | `scroll_to` |
|---|---|---|
| Effect | Scrolls at a viewport position | Scrolls an element into view |
| Input type | `BetaBrowserScrollInput` | `BetaBrowserScrollToInput` |
| Target type | `BetaBrowserCoordinateTarget` | `BetaBrowserRefTarget` |
| Target's `type` value | `"coordinate"` | `"ref"` |

For `scroll`, the `target` must be a coordinate target. Such a target holds two numbers: `x` counts pixels from the left edge of the viewport, and `y` counts pixels from the top edge. Neither may be lower than 0. The unit is viewport pixels, which is the same frame as a full-viewport screenshot.

```json
{ "type": "coordinate", "x": 640, "y": 360 }
```

For `scroll_to`, the `target` names an element. Its `ref` string, for example "ref_7", comes from a prior `read_page` or `find` result.

```json
{ "type": "ref", "ref": "ref_7" }
```

References carry two limits. Each one is scoped to the tab that produced it, and it becomes stale after navigation or a major re-render.

The two actions handle tabs in the same way. Both accept an optional `tab_id` that names the tab to act on, as `get_page_text` also does. When `tab_id` is omitted, the action goes to the active tab.